Fatima upgraded her video-transcoding MCP server to the 2026-07-28 revision, and the Inspector tab where she used to watch long jobs has vanished. Her server still declares the same capability as before.

The cause is how the MCP Inspector gates its **Tasks** tab. Tasks change more than any other feature between the legacy era (before 2026-07-28) and the modern era, and the condition for showing the tab changes with them. On a legacy connection, the tab appears when the server advertises `capabilities.tasks`. On a modern connection, tasks are an extension, `io.modelcontextprotocol/tasks` (SEP-2663), and the tab appears only when the server advertises that extension. Fatima checks the negotiated era on the badge in the **Protocol** tab's Messages header. If it is modern, her server has to advertise the tasks extension.